**Self-managed Kubernetes cluster, no SPIRE. How can pods authenticate to the Claude API?**

Use the cluster's projected service account tokens with Workload Identity Federation (WIF). WIF authenticates workloads to the Claude API with short-lived identity tokens from an identity provider you already operate, and it accepts these tokens from self-managed Kubernetes clusters. They are native to Kubernetes, so this route suits a cluster without SPIRE. The guide is "Use WIF with Kubernetes".

A cluster running SPIRE, the open-source reference implementation of the SPIFFE workload identity standard, has another WIF option. Its pods can present JWT-SVIDs, which are signed JSON Web Tokens carrying the workload's SPIFFE ID. For your cluster, projected service account tokens are the matching choice.